Choosing between more troubleshooting and a different path is the last of five steps, not the first. Before deciding, a researcher admits that the project is stuck, moves up to strategic evaluation (Level 2) to look with fresh eyes, asks what technology or knowledge has newly made possible, and generates 3 alternatives. Anthropic's bio-research plugin prescribes this framework for major branch points in Phase 3, "Decision Points", of its Decision Tree Navigation skill.